**Five partly gateway-routed Console pages on Claude Platform on AWS**

**Workspaces**, **Agents**, **Rate limits**, **Agents overview**, and **Compliance** use the AWS gateway, where IAM actions govern access, for only part of their content in the Claude Console on Claude Platform on AWS:

- **Workspaces**: through the gateway, except spend limits.
- **Agents**: through the gateway, except the **Observability** tab.
- **Rate limits**: only the **Request higher limits** button.
- **Agents overview**: only the list of agents.
- **Compliance**: only the **Compliance API** toggle.

The remaining parts reach Anthropic directly and bypass IAM action checks.